**Output token count looks far too small**

*My dashboard says a streamed Claude reply with a sentence and a tool call used 2 output tokens. That can't be right. Where should I be reading usage?*

A Messages API stream reports `usage` in two places, and you're reading only the first. In an example tool-use stream from `claude-opus-5`, the opening `message_start` event carries this inside its message object:

```json
"usage":{"input_tokens":472,"output_tokens":2}
```

The `message_delta` event, sent after the content blocks and before `message_stop`, carries this:

```json
"usage":{"output_tokens":89}
```

In that example, `input_tokens` (472) appears only at the start, while the later event shows `output_tokens` at 89. Your dashboard needs to capture both events.